An agent with async tool results in its history still has a way to get a shorter conversation in the Claude Messages API. Compaction at a token threshold is configured as a `context_management` edit and works with async tools, on the condition that no `compaction` block from compaction on demand is in `messages`. What the agent must not send is the `compaction` parameter. With a running or late result present, ended calls included, that parameter causes the 400 error `` `compaction` cannot be used with a running or late `tool_result` ``.